`mcp.middesk.com` is where Middesk's hosted MCP server is reached, and the piece that connects Claude to that address is the Middesk connector. That connector ships inside the Middesk plugin in the Claude plugin marketplace. Two further components come with it, one for finding businesses and one for verifying them, and their names are `lookup` and `verify`.